The conversation ID option of the Anthropic Go SDK, `option.WithOpenTelemetryConversationID`, tags a Messages API call with an OpenTelemetry conversation ID. Its argument is the ID as a string, for example `"conv_42"`. Used as a request option, meaning an option given to one call, it is written after `ctx` and `params` in the argument list of `client.Messages.New`.

```go
message, err := client.Messages.New(ctx, params, option.WithOpenTelemetryConversationID("conv_42"))
```